**Why a paused Claude Science chat may offer no feedback option**

A member whose chat is paused by Claude's safeguards may see the **Chat paused** card without any link for sending feedback. One cause is the organization's encryption setup: the Claude Science desktop app hides **Send feedback** on that card whenever customer-managed encryption keys, known as CMEK, are enabled for the organization. Access to the standalone app ended December 16, 2026, with Enterprise access ending January 8, 2027.